To keep using a shell after Claude Platform admin work, unset `ANTHROPIC_AUTH_TOKEN` and restore `ANTHROPIC_API_KEY` if you use one; closing the shell undoes the variable changes too. The `ant` CLI's active profile also has to be reset, and the command depends on whether a second profile exists. If `default` was active before the admin sign-in, `ant profile activate default` returns to it. When there is no other profile, the command is `ant auth logout --all`, which removes all profiles and credentials and revokes the tokens on the server.